The Files API on self-hosted Claude Managed Agents 0.20.0, which has the beta `self-hosted-files-2026-12-09`, requires cleanup before you redeploy an older release. While 0.20.0 still runs, stop giving agents work, let sessions finish, and download the outputs that you need, since the old release can't serve them. After that, have clients stop sending `self-hosted-files-2026-12-09`, because the old release can refuse it.